**When to contact Anthropic's Support team about a Link purchase**

Anthropic's Support team (https://support.claude.com/en/articles/9015913-how-to-get-support) handles cases where Claude Duet selected a different product, store, quantity, or option than the user requested, or where Claude Duet itself did not work correctly. A user can also tell Claude Duet what happened directly in the chat, and it will pass the report to the team. Claude Duet pays with Link, Stripe's digital wallet, in a research preview for Pro and Max plans in the US.